The escalation rules in the On-Call Kit's fictional example merge-queue reference (Anthropic's anthropics/oncall-kit) cover three cases. A fully stalled queue with climbing depth is page-severity per `ONCALL.md`. Elevated wait during a visible merge wave goes in the morning log, with no page. After a stuck head PR, the pull request blocking the front of the queue, is evicted, the expected resolution window is one queue cycle, about 15 minutes in the example. If depth doesn't start draining, the head wasn't the cause, and triage goes back to first checks with capacity ruled in.